**Q: I figured the CSV headers just keep the hyphenated ASM names, like `viable-cell-density`. Is that how the instrument-data-to-allotrope skill does it?**

It isn't. The flattening guide for this skill, part of Anthropic's Bio-Research plugin, uses snake_case (lowercase words joined by underscores) with descriptive suffixes when it turns hierarchical ASM JSON into flat columns. A hyphenated ASM name is underscored, so `viable-cell-density` becomes `viable_cell_density`. The `.value` part of a field becomes the suffix `_value`, or is omitted if obvious. The `.unit` part becomes `_unit`. That is why the guide's cell-counting output has `viable_cell_density` for the number, with no `_value` suffix, beside `viable_cell_density_unit` for the unit. The convention also lists a rename from `measurement-time` to `measurement_datetime`.